**I inherited our Inference hooks config. The server logs show denies, users aren't being stopped, and there's a badge saying "Shadow mode — not blocking". What does it mean?**

The **Shadow mode — not blocking** badge on the Inference hooks settings page tells you that shadow mode is active for your Claude Enterprise organization. In that state, **Enforce verdicts** is on and **Mode** is set to **Shadow mode**. Your AI security server receives what the organization chose to check and returns verdicts, but a deny doesn't block the request, which matches your logs.

To make denies take effect, change **Mode** under **Failure handling** to **Allow the request** or **Block the request**. With **Check files** (beta) on, a few files can still be refused while the badge shows.